# Questions and answers: paths, namespaces and return types in the Anthropic Python SDK

**A request went to POST /v1/messages. Which method sent it?**
The path alone does not settle it. Both `client.messages.create(**params)` and the beta `client.beta.messages.create(**params)` use it. The non-beta method returns a `Message`, and the beta method returns a `BetaMessage`.

**Does token counting work the same way?**
Yes. POST /v1/messages/count_tokens serves `client.messages.count_tokens`, which returns `MessageTokensCount`, and `client.beta.messages.count_tokens(**params)`, which returns `BetaMessageTokensCount`.

**Do the results of a beta message batch arrive as `BetaMessage` objects?**
The declared type is different. `client.beta.messages.batches.results(message_batch_id)` reads GET /v1/messages/batches/{message_batch_id}/results and returns a `JSONLDecoder[BetaMessageBatchIndividualResponse]`.

**How does the beta namespace provide model information?**
With a model ID, `client.beta.models.retrieve(model_id)` calls GET /v1/models/{model_id} and returns a `BetaModelInfo`. Without one, `client.beta.models.list(**params)` calls GET /v1/models and returns `SyncPage[BetaModelInfo]`.

**Does "beta" appear in these URL paths?**
No. The word shows up in the Python attribute `client.beta` and in the `Beta` prefix of the types, while /v1/messages and /v1/models carry no such segment.

**Are Academy enrollments under `client.beta` too?**
They are listed from the organization namespace with `client.organization.academy.enrollments.list(**params)`. That call is GET /v1/organizations/academy/enrollments, and it returns `SyncPageCursor[AcademyEnrollment]`, a type without the `Beta` prefix.

```python
def sample(client, model_id, message_batch_id):
    info = client.beta.models.retrieve(model_id)
    results = client.beta.messages.batches.results(message_batch_id)
    enrollments = client.organization.academy.enrollments.list()
    return info, results, enrollments
```